Banning a community member, creating a community invite, deleting a podcast episode or show, and adding a segment to a newsletter list are five beehiiv actions that have a tool named after them for Claude. In that order, the tools are `ban_community_member`, `create_community_invite`, `delete_podcast_episode`, `delete_podcast_show` and `add_segment_to_newsletter_list`. They come with the beehiiv connector, which is listed in the Claude marketplace on claude.com.